**How do I list an environment's work items on Claude Platform on AWS? A bearer token doesn't seem to be the pattern there.**

On Claude Platform on AWS, the beta List Work Items endpoint uses AWS credentials in place of the environment key. The request goes to a regional host and is signed with SigV4 through curl's `--aws-sigv4` and `--user` options:

```bash
curl https://aws-external-anthropic.$AWS_REGION.api.aws/v1/environments/$ENVIRONMENT_ID/work \
    -H 'anthropic-version: 2026-10-21' \
    -H 'anthropic-beta: managed-agents-2026-04-01' \
    --aws-sigv4 "aws:amz:$AWS_REGION:aws-external-anthropic" \
    --user "$AWS_ACCESS_KEY_ID:$AWS_SECRET_ACCESS_KEY" \
    -H "x-amz-security-token: $AWS_SESSION_TOKEN" \
    -H "anthropic-workspace-id: $ANTHROPIC_AWS_WORKSPACE_ID"
```

`$AWS_REGION` appears in both the hostname and the signing string. The session token travels in the `x-amz-security-token` header, and the workspace ID goes in the `anthropic-workspace-id` header.